Matching a user's telemetry to that user's Compliance API records is possible because the two share a user account identifier. The same telemetry can be fed into standard security information and event management (SIEM) pipelines, with Splunk and Cribl as the examples Anthropic named on April 9, 2026. This telemetry consists of the OpenTelemetry, or OTEL, events emitted by Claude Cowork, offered on Team and Enterprise plans.